Greenhouse growers ask an agriculture app which beds dried out overnight. The sensor tool returns every moisture reading for every bed, Claude reads all of them, and the reply names perhaps three beds. The app's token spend tracks the number of sensors, and it rises each time a grower expands.

Programmatic tool calling (PTC) on the Claude API changes what gets counted. Claude writes a script that runs in the code execution container and calls the sensor tool as a function. The script handles the results with normal control flow: a loop over the beds, a filter for low readings, a branch for sensors that reported nothing. Raw readings go to the running code and stay out of Claude's context.

Only the script's final output, the short list of dry beds, returns to Claude. Token cost scales with that output, not with the intermediate results.